Visitors to a museum's chat guide can tap "kids' mode" at any point, which should replace Claude's instructions and add a quiz tool. After the first reply has arrived, the SDK rejects the developer's attempt to send a turn with the new setup.

The guide uses the SDK helper for message threads, a beta Messages API feature where the Claude API stores the conversation and `system` and `tools` go only in the create request. Once a thread has a response, the helper refuses a turn that changes either. There are two routes: start a new thread from the helper's `params`, or `fork` the thread and `update` the fork before its first turn. Both send the whole conversation in a new create request. On models such as Claude Opus 5.6, the change invalidates earlier `thinking` and `redacted_thinking` blocks, and the request can return a 400 unless they are left out. A fork keeps them.